**The Zoom-hosted agent portal for Cobrowse**

The Zoom-hosted agent portal is how support agents connect to sessions in the Zoom Cobrowse SDK setup described by the get-started guide of the partner-built Zoom plugin for Claude. The agent's page embeds an iframe that loads this portal. Of the two roles in a cobrowse session, the customer (role_type=1) integrates the SDK into their website, whereas the agent (role_type=2) interacts with the customer through the embedded iframe.